Paying subscribers of a plant-identification app unlock a watering-reminder function mid-chat. In testing on the Claude API with `claude-sonnet-5-6`, the unlock request is rejected with a 400 error whose `error.details.error_code` is `tool_reference_unresolved`.

The app uses mid-conversation tool changes, a Messages API beta turned on here with the `inline-tools-2026-09-15` header. Its `tool_addition` block points at `{"type": "tool_reference", "name": "set_reminder"}`, but the developer left `set_reminder` out of `tools` to keep it from free users. A reference to a name that isn't declared in `tools` returns a 400 error, whether it comes from a `tool_addition` or a `tool_removal` block. The `tool_reference_unresolved` code is what the Claude API sets for this case.

The fix is to declare `set_reminder` in `tools` from the start with `defer_loading: true`, which withholds it until the `tool_addition` block surfaces it.